**Troubleshooting: a Claude Managed Agents session budget is far smaller than intended**

**Symptom.** A developer wanted to let a Claude Managed Agents session spend up to $500 and entered "500" as the amount of its session budget. The ceiling turned out to be one hundredth of the plan.

**Cause.** A session budget is a hard dollar cap on a single Managed Agents session, but its amount is expressed in cents. The value "500" therefore caps the session at $5.

**Fix.** Multiply the dollar figure by 100.

| Intended cap | Budget amount |
| --- | --- |
| $5 | "500" |
| $50 | "5000" |
| $500 | "50000" |

**If the amount is right and the work still does not fit.** First check the estimate behind the cap. Claude models charge by the token, and Anthropic's Pricing page (platform.claude.com/docs/en/about-claude/pricing) has the current per-token price of each Claude model, so rework the estimate with the rates for the model the session runs.

Then look at what the work costs. A budget limits spending, and it counts among the tradeoff levers, which exchange cost for intelligence. To practice reducing the cost of each task, run Anthropic's cookbook "cost optimization on the Claude API". That notebook takes a working agent through the cost levers in sequence, adding one per step and showing the resulting cost per task.